**What is the Operations plugin for Claude actually meant to do?**

The Operations plugin is listed in the Claude plugin marketplace on claude.com, and its purpose is optimizing business operations. Its listing names five areas of work: vendor management, process documentation, change management, capacity planning, and compliance tracking. In practice that covers jobs such as comparing vendor proposals, writing down how a process runs, planning a system change, forecasting team workload, and keeping track of compliance requirements. The listing sums up the aim with the line "Keep your organization running efficiently," and it offers an "Add to Claude" link for adding the plugin.